Room to write can take whatever form suits a worksheet, because the block that asks for it, `workspace`, describes a purpose and leaves the appearance open. All blocks in `differentiation.json` work this way: they name what a thing is, and the look is Claude's to design. The content itself is fixed. Anthropic's `k12-lesson-differentiation` skill requires that nothing in a document be left out of its Claude Doc or Design pages and that shared wording appear verbatim.